The `ncr-writeup` skill, which writes nonconformances in Anthropic's Claude for Manufacturing plugin, covers the case of a gage whose calibration lapsed. It treats every inspection that gage performed since the lapse as suspect. The skill's scope-and-containment reference describes a lapsed gage as "one of the most common audit findings there is" and says the resulting scope is usually much larger than anyone first assumes.